**Worked example: changing Snake on a Cardputer-Adv**

Suppose a maker has a Cardputer-Adv that was provisioned with the m5-onboard skill and wants to alter the Snake app. The cardputer-buddy skill of the cwc-makers plugin, from Anthropic's claude-plugins-official repository, supplies dev loop tooling for this in the `buddy/scripts/` directory of the `build-with-claude` clone. In this example the device's port, as reported by `detect.py`, is `/dev/cu.usbmodem1101`.

Snake is one of three apps that the bundle keeps in `/flash/apps/` on the device. The file is `snake.py`, and its neighbours are `hello_cardputer.py` and `claude_buddy.py`, the BLE client that connects to Claude Desktop's Hardware Buddy. Only `snake.py` changes here.

After editing, the maker sends the one file. The `push.py` script transfers a subset of files over USB-serial, and `--files` names them:

```bash
python3 buddy/scripts/push.py --port /dev/cu.usbmodem1101 --files apps/snake.py
```

No re-flash is involved. To see what the device reports, the maker watches its logs with `tail_serial.py`, for which the port is the only option shown:

```bash
python3 buddy/scripts/tail_serial.py --port /dev/cu.usbmodem1101
```

Later the maker wants to check what is at the top level of the device's storage. The `repl_run.py` script executes a one-shot command in the device's REPL (read-eval-print loop), with the MicroPython code passed as the `--script` option:

```bash
python3 buddy/scripts/repl_run.py --port /dev/cu.usbmodem1101 --script "import os; print(os.listdir('/flash'))"
```

That command imports `os` and prints the listing of `/flash`, the location where m5-onboard installed the bundle.